To confirm that an SSH user can start both programs preinstalled for Claude Desktop on a Linux host, have each one print its version from that user's account. This comes after the ownership, mode and checksum checks; if any of those failed, neither file should be run yet. The remote server should report the SSH helper version and Claude Code should report the Claude Code version that was installed. Both programs take the `--version` flag:

```bash
HELPER="<SSH helper version>"
CODE="<Claude Code version>"
P=/usr/libexec/claude-desktop-ssh
"${P:?}/srv/${HELPER:?}/server" --version
"${P:?}/ccd-cli/${CODE:?}" --version
```